**What does the Cloverleaf plugin in the Claude marketplace actually do?**

The Cloverleaf listing in the Claude marketplace brings Cloverleaf's personality insights into Claude. Its purpose is to help you understand how you and your colleagues work together, and to give you coaching on those working relationships from within a Claude conversation. Cloverleaf describes that coaching as "grounded in real assessment data, not generic advice," meaning that it draws on personality and strengths assessments which people on your team have completed. That characterization is Cloverleaf's own wording for its product. Using the plugin requires a Cloverleaf account with completed assessments.